`JSONRPCRequest`, in the Model Context Protocol (MCP) 2026-07-28 schema, is a request that expects a response. It has three required fields: `jsonrpc`, fixed to the string `"2.0"`; `id`, of type `RequestId`; and `method`, a string. The fourth field, `params`, is optional and is an object with string keys and values of any type.

```typescript
interface JSONRPCRequest {
  method: string;
  params?: { [key: string]: any };
  jsonrpc: "2.0";
  id: RequestId;
}
```